**I keep hearing about "bundles" in Claude Tag. What are they, and why did Carvana care so much?**

A bundle is a packaged set of instructions, tools, and access scoped to one team's use case, and it can be dropped into a single Slack channel. In Anthropic's case study, this was the feature that sold Alex Devkar, Carvana's SVP of Engineering and Analytics, on Claude Tag. "Bundles are one of Claude Tag's most valuable capabilities," he said. "They allow us to tailor the instructions, tools, and access to how each team works, making the experience both useful and scalable." Devkar also valued having Anthropic behind the product "from hosting and authentication to the underlying infrastructure," which he said let Carvana's teams focus on business problems.